**Q: Claude API, beta organization endpoints. Route for seeing everyone in a workspace?**

The endpoint is called List Workspace Members, and it uses the GET method:

```
GET /v1/organizations/workspaces/{workspace_id}/members
```

The single placeholder, `{workspace_id}`, is replaced with the ID of the workspace whose members should be listed. The path ends at `/members`, with no user ID after it. A GET request that appends `/{user_id}` reaches a different endpoint, Get Workspace Member, which deals with one member. The method matters too: in the Claude API's beta organization endpoints, a POST to this same `/members` path is Create Workspace Member.